A member with no daily cap is not necessarily free of spend limits, because each period resolves on its own and a weekly or monthly limit may still apply. In responses from `GET /v1/organizations/spend_limits/effective`, the beta Claude API endpoint for Claude Enterprise organizations only, the absence of a limit for one row's `period` shows up as a `null` in `amount`. Otherwise `amount` holds the effective limit as a non-negative integer decimal string, counted in the minor unit of `currency`, which is cents for USD.